Every Monday, Tobias types nearly the same instructions into Claude Code, points it at the same codebase and hooks up the same outside tools. He maintains the booking system for a chain of climbing gyms and wants to describe the job a single time and have it start without him.

A routine in Claude Code, introduced by Anthropic in research preview on April 14, 2026, fits this. A routine is an automation that is configured once. The configuration includes a prompt that says what to do, a repo to work in and connectors. After that setup, the routine can be run in three ways: on a schedule, from an API call, or in response to an event. Tobias would put his Monday instructions into the prompt, attach his repo and connectors, and pick the trigger that matches the job, which for him is a schedule.